When an organization switches on its setting for the unified Chat and Cowork experience, the change is logged in the activity feed of the Claude Compliance API, which `GET /v1/compliance/activities` returns. Switching the setting off is logged too, under a separate name. Turning it on produces `org_chat_cowork_unified_enabled`, while turning it off produces `org_chat_cowork_unified_disabled`.

```http
GET /v1/compliance/activities?activity_types[]=org_chat_cowork_unified_disabled
```